Knowing that a score shifted after a tool was added to a Claude app is only half the story, since a reader of the `/claude-api build-eval` report also needs the reason. A written account of what changed and why is kept in the variant's `change.md`, and without it the movement goes unexplained. The edits themselves are displayed as a diff taken from `change.patch`. Both appear in the report's Harness Changes panel.